# Schema note: one warehouse table for both kinds of Claude Enterprise project

A team wants a single table of project usage from the Claude Enterprise Analytics API. Two endpoints have to feed it, because each reports only its own kind of project.

| | Classic projects | New projects experience |
| --- | --- | --- |
| What a project is | A bundle of chats | One ongoing conversation in which Claude coordinates related work, with a thread per task |
| Endpoint | `/v1/organizations/analytics/apps/chat/projects` | `/v1/organizations/analytics/projects` |
| `project_id` prefix | `claude_proj_` | `chan_` |
| Count field | `distinct_conversation_count` | `distinct_session_count` |

**Key.** `project_id` values do not collide, since no ID is returned by both endpoints.

**Loader.** The new endpoint accepts the same query parameters as the classic one, so request code can be shared. Its `project_id` filter accepts only `chan_` IDs.

**Nullable columns.** Rows from the new endpoint include `project_status`, which is `active` or `archived`, or `null` once a project is deleted. The name column must allow `null` as well: `project_name` is `null` when a project is private, deleted, or unnamed.

**Upgrades.** When someone upgrades a classic project, the classic one is archived and a project with its own `chan_` ID is created in the new experience. The chats remain in the classic project. Both rows can end up in the table, and the API offers no field that ties them together, so a row count can include the same upgraded project twice.

**Trend lines.** Usage in the new experience is excluded from classic figures. Expect a classic-only chart to be able to decline as users move over.